**Why workflow subagents start over after backgrounding in Claude Code**

Subagents of a Claude Code dynamic workflow begin again from the start if the session is sent to the background while they're running. Backgrounding stops them, and they rerun once Claude relaunches the workflow in the background session, the kind listed in agent view (research preview). Claude Code gives warning before this happens: pressing `←` brings up the number of subagents that would stop, along with a `Stay` option, in the `Background this session?` dialog.